The Message Batches API treats `thinking.block_binding.prefix_mismatch_behavior` as optional for each item, and omitting it rules out one failure: the 400 error that says a thinking block is bound to a different conversation. That error comes from the prefix check of preserved thinking, which a block fails when earlier content changed after Claude produced it, or when a thinking block between others was left out or moved. For a batch item without the setting, the Claude API drops the invalid thinking blocks. On some models it can let them through instead.